A treasury analyst at a firm with thousands of counterparties worries that an export from TRES Finance might capture only the first few hundred. The `tres-export-3rd-party-contacts` skill in the TRES Finance plugin deals with this by paginating, that is, fetching results in batches. Its first call to the GraphQL query `accountTxsSummary` uses these variables:

```json
{
  "limit": 500,
  "offset": 0,
  "identificationState": "UNIDENTIFIED",
  "excludeInternalAccounts": true,
  "fiatCurrency": "usd"
}
```

The call asks for up to 500 unidentified addresses, with internal accounts excluded and fiat values in USD. The response includes `totalCount`, the number of entries available. The skill instructs Claude to raise `offset` by 500 on each further call and keep going until every entry counted in `totalCount` has been collected.